Brendan Kereiakes, Product Lead for Core, Growth & Teacher AI at the education company ClassDojo, described teachers as "overwhelmed and under-supported" in Anthropic's ClassDojo case study. He said ClassDojo examined where teachers' time was going and identified lesson planning, developing behavior interventions, and writing communications both internally and to parents as the major time-consuming activities. Many teachers, he added, report spending half their time on paperwork instead of instruction, which leads to twelve-hour workdays and burnout.